**Questions and answers: documents and projects in the Vasara plugin**

**What is Vasara?**
It is a plugin listed in the Claude marketplace that searches case law and legislation across Lithuania and the EU. In the words of its listing, it "gives Claude direct access to Lithuania's primary legal sources – with citations it can verify."

**Can it search inside a single case or document?**
Three tools are named for searching chunks, which are portions of a longer text. `search-chunks-from-court-case-by-number` takes its name from court cases identified by number. `search-chunks-from-document-by-id` and `search-chunks-from-document-by-title` cover documents, one by ID and the other by title.

**Which tools have to do with a project's documents?**
Two of them name project documents: `get-project-documents-list` and `get-project-document-content`. By their names, the first returns a list and the second returns content. A third tool, `select-project-or-grid`, refers to choosing a project or a grid.

**What tools mention insight grids?**
Four do so by name: `list-project-insight-grids`, `get-insight-grid-snapshot`, `calculate-insight-grid` and `query-insight-grid-cells`. Counting the three tools in the previous answer, Vasara has seven project and insight-grid tools.

**How do the chunk tools and the project tools differ?**
Going by the names, the chunk tools all begin with "search" and point at one case or one document. The project and grid tools use other verbs: select, get, list, calculate and query.